**How long should my app sit idle after `end_turn`?**

*Claude Messages API, async tools. Slowest tool takes around ten minutes. Pick me a number.*

Choose something above ten minutes. After Claude ends its turn with calls still marked `"running"`, your application does the waiting, and the API measures no timeout. Set your own limit and make it longer than your slowest tool takes.

Once the limit passes, end the running calls. For each one, write a `failed` result whose `content` starts with what identifies the work, such as the job ID, continues with any output you haven't sent, and ends with `This tool call was stopped before it finished. Its outcome is unknown.` A `failed` result only tells Claude that the call has ended, so stop the work itself in your own code.